A `DlpWebhookStatusError` entry can carry two extra details in the **Recent errors** list of Inference hooks, the Claude Enterprise feature that requests verdicts from your AI security server. One is the HTTP status that your server returned. The other is the size of the request body that Anthropic sent. Together they look like `HTTP 413` · `1.3 MB`. The error type itself means that the server answered with a status other than 200.